**Someone in our MCP Working Group said my proposal passes if nobody replies. Is that real, and how long do people get to object?**

That is lazy consensus, the default decision method for Model Context Protocol Working Groups under SEP-2149 (Final, created 2025-01-15). The proposal is announced with a clear deadline, which is at least 5 days for minor items and 10 days for significant items. Silence counts as consent, so the proposal is accepted if no blocks are raised by the deadline. Any WG Member, meaning a group's sustained contributor with demonstrated expertise, may block it with a documented objection. A bare "no" is not sufficient, because a block must propose alternatives or clear criteria for resolution.